A profanity filter runs over every piece of text in a children's storytelling app, including the conversation history that the app sends back to the Claude API. When Claude calls the app's tool for looking up character names, the next request is rejected.

The filter is touching content that must stay intact. In a tool-use conversation, Claude's assistant message can contain `thinking` and `redacted_thinking` blocks along with the `tool_use` block that requests the tool. The thinking blocks in the latest assistant message cannot be modified. If the app sends them back altered when it continues after the tool call, the request fails with a 400 `invalid_request_error`.

The developer should keep the filter away from that message in the history. The whole assistant message goes back exactly as Claude returned it, and the app then appends its `tool_result`, the block that carries the tool's output.